**My understanding is that in the Zoom plugin's rest-api skill I should take path names from the reference file and only use the examples for how calls fit together. Have I got that right?**

Yes. The Video SDK API reference, `video-sdk-api.md`, in the partner-built Zoom plugin for Claude says it is meant for endpoint discovery and inventory. It points to the `examples/` directory of the `rest-api` skill (written there as `../examples/`) for orchestration patterns, and it warns that those examples are not the canonical source of path names. When you need to confirm how a Video SDK path is spelled, check the inventory file, whose paths are generated from the official Zoom API Hub OpenAPI document.